Show older messages is an option in Claude Code for VS Code that brings earlier messages back into a session. It applies in two situations: when a user reopens a session that was compacted, and when a user is working in a very long session. Anthropic shipped it the week of December 14–18, 2026, and named it among that week's highlights.